`inference_data_privacy.safeguards_storage` on the Anthropic Terraform resource `anthropic_beta_workspace` follows particular rules for organizations with zero data retention. Setting it to `none` turns retention off and detaches this field's External Storage. Changing it to `external` turns retention on. To change it to `internal`, meaning no External Storage, these organizations must use the Console.

```terraform
inference_data_privacy = {
  safeguards_storage = { none = {} }
}
```